**Troubleshooting: support bot test questions that are too tidy**

**Symptom.** The test questions for a Claude prompt template that answers customers from policy documents read like FAQ headings. Each one is formal and complete, and each is fully answered by a single policy entry.

**Compare them with a realistic target.** The Claude Cookbook recipe on synthetic test data (August 2024), a Python notebook with `MODEL_NAME = "claude-sonnet-5-5"`, shows Claude describing the QUESTION variable of such a template before generating a value for it. In that example output, the description was of a message typed by a human customer into a support form or chat widget: casual in tone, between one sentence and a few, possibly a little frustrated or lacking context.

**Include an exception and a gap.** In the same output, Claude chose to write about returning a product that falls under an exception in the policy. It also planned a related follow-up that the documents cover only in part. This matched its summary of the template, which said the bot should give policy-grounded answers without inventing information and should handle questions that the policies cover partly or not at all.

**Supply the ideal reply.** A golden answer is the response that the bot should give to a test case. The recipe describes two ways to get one: the developer writes it from scratch, or Claude drafts an answer and the developer edits it to taste.